**We're about to ship an Agent Skill through the Claude API, and its scripts have third-party dependencies. What should I do about them beforehand?**

Do two things. Write the required packages into `SKILL.md`, the Skill's main instruction file, so the dependencies are explicit. Then check each one against Anthropic's documentation for the code execution tool to confirm that it's available. The second step matters for your case in particular: Skills run in the code execution environment, and on the Claude API that environment has no network access and can't install packages at runtime. A missing library can't be added while the Skill runs. claude.ai is different, since it can install from npm and PyPI and pull from GitHub repositories.